Restricting a skill lookup to those Anthropic created, or to those a user created, takes one string in the Anthropic Terraform provider. The value `"anthropic"` selects Anthropic-created skills only, while `"custom"` selects user-created skills only. That string goes in `source`, the lone attribute of the `find_one_by` argument on the `anthropic_beta_skill` data source. Both `find_one_by` and its `source` attribute are optional.

```terraform
data "anthropic_beta_skill" "from_anthropic" {
  find_one_by = {
    source = "anthropic"
  }
}
```